A homebrew-supply shop's assistant changes gear once a customer picks a beer style: new instructions, plus a hop calculator. The code on Claude Opus 4.7 rewrites the opening prompt and the tool list at that moment, and the developer wants a replacement that keeps cached prompts useful.

Claude Opus 5.6 needs append-only conversations, and by default it returns a 400 error if the `system` prompt, `tools`, or messages before a returned thinking block change. Two append-only patterns fit, and both keep prompt cache hits. For instructions, append a `role: "system"` message, on a supported platform. For tools, add or remove them in a system message, a beta feature that needs the beta header for the platform.

Timing matters for this shop. Claude Opus 4.7, 4.6, 4.5 and 4.1 and Claude Sonnet 5 don't support appended `role: "system"` messages, so the instructions change ships with the model switch.